Tomás is writing a dashboard that shows when a retailer's agent deployments were stopped and started again. He found the stop events easily, but searching the activity types for the word "resumed" in a type name gave him nothing. The Claude API's compliance activity feed, `GET /v1/compliance/activities`, uses a different word. Pausing an agent deployment on the API platform is recorded as `platform_agent_deployment_paused`, and resuming one is recorded as `platform_agent_deployment_unpaused`, which is returned as a `PlatformAgentDeploymentUnpaused` object.

```
GET /v1/compliance/activities?activity_types[]=platform_agent_deployment_unpaused
```

Both activities include the required `deployment_id` (for example "depl_01HX..."), so Tomás can match each resume to the pause of the same deployment. To fetch the pair together, he gives both type names to `activity_types[]`, which accepts an array.